**Owner disabled the default, yet a whole Slack workspace still stores "on"**

*What cleans that up? Python.*

The final audit does. With the Claude Tag API (beta, Claude Enterprise organizations only), go through every channel and workspace, and clear `enabled` on each workspace and each unapproved channel that stores `true`. Clearing means sending `null`, or `None` in Python, so the setting is inherited again:

```python
client = anthropic.Anthropic()

client.beta.organization.claude_tag.slack_workspaces.update(
    "slws_011CZkZnWa7xPc3uJfZe5LgT",
    settings={"enabled": None},
)

client.beta.organization.claude_tag.slack_channels.update(
    "slch_011CZkZmRt4vNq8sHbYw2KdX",
    settings={"enabled": None},
)
```

Leave `true` in place on approved channels. Once this is done, a channel that Claude is invited to later inherits the off default as well, and Claude stays off there.